**A working feature is not necessarily a covered feature**

Some features remain usable in a Claude Enterprise organization while sitting outside its Business Associate Agreement (BAA), even after HIPAA is turned on. Others are disabled, and a third group is covered by the BAA. Only that covered group should handle protected health information (PHI). This three-way split is how feature availability works in the HIPAA-ready Enterprise offering, and administrators should learn where each feature lands and set up the workspace to match.